**Q: Any real numbers on how much context the Claude memory tool saves across sessions?**

The Claude Cookbook's context engineering notebook has one recorded comparison using the Claude API memory tool, `memory_20250818`. Session 1 saved a notes file of roughly 3,000 tokens covering four review documents of about 27,000 tokens each. A follow-up task then required eight organisms. With access to that file, the agent read the notes, skipped the four documents already covered and read only the other four, reaching about 170,000 tokens of context after its document reads. With an empty memory directory, it read all eight and reached about 333,000 tokens. These figures describe that demo's documents and task, where the saved notes covered half of the reading.